**Starting a spend review of our Claude API app. What should I read before I put numbers in it?**

Fetch two current Anthropic pages, and fetch them together at the start. The Pricing page gives per-model rates and multipliers, such as the multipliers that apply to prompt cache writes and reads. The Cost Optimization page gives the current measured expectations for cost-cutting levers and the recommendation for which model to start with.

Both come before any dollar amount, multiplier or published figure goes into the review. The same gate covers code, so a rate constant in a script needs the lookup as much as a table in a report does. Rates or figures that you remember, for any model, don't count as a source.